A site reliability engineer at a media company hosts a Claude apps gateway on Kubernetes. The cluster's OpenTelemetry collector listens on plain HTTP at an internal service address, and she wants Claude Code usage metrics to reach it.

That address won't work as it stands, because each URL under `telemetry.forward_to` in `gateway.yaml` must use `https://` unless the collector is on the gateway's own loopback interface. She has two options for an in-cluster collector.

The first is to expose the collector over HTTPS at its own internal address:

```yaml
telemetry:
  forward_to:
    - url: https://otel-collector.internal.example.com
```

The second is to run the collector as a sidecar and set `CLAUDE_GATEWAY_ALLOW_LOOPBACK=1` in the gateway's environment. The variable is required there: without it, `http://localhost:<port>` has every export blocked with `ECONNREFUSED_SSRF`, and `http://127.0.0.1:<port>` or `http://[::1]:<port>` fails boot.